# Design Note: A Hill-Climb Report the User Can Act On

Eval hill-climbing improves a Claude-powered app through rounds of measuring against a fixed eval and editing the codebase. Its closing text report goes in the pull request description or a markdown file. The user merges the diff only if this report earns their trust, which shapes several of its parts.

Explanations are specific. A line as vague as "reworded the system prompt" is insufficient, because the reader needs to know why the edit helps.

Acceptance can be partial. Every change currently applied is listed with the one-sentence rationale from `change.md`, the per-round change record, plus a tag. `[TUNE]` marks a score-improving judgment call that is reasonable to decline. `[REQUIRED]` marks a repair, for instance to a parameter that the target model answers with an error.

Model comparisons are checked for confounds. Failures get classified for each model before any gap is quoted. Suppose the harness, the code running the eval, rejects a tool-calling convention used by just one model. That is a harness bug and no evidence about capability, so the gap appears both including and excluding those attempts.

Open ideas are volunteered. The report might note that the judge could switch to `claude-sonnet-5-6`, that a tool description remains vague, or that `effort=medium` seemed good for latency without a prompt re-tuned to match. Ideas too large for the allowed target are listed too.

The handoff names a successor where one fits. After a climb aimed at neither cost nor latency, a user who still cares about spend is pointed to `/claude-api cost-optimize`, and one who cares about speed to `/claude-api latency-optimize`. These workflows begin with where money or time goes and keep the eval as their quality check.